A call center is hiring forty seasonal agents, and its systems administrator, Grace, wants to put them all on Zoom Phone at once and later change many of their properties together rather than one person at a time.

Zoom Phone has batch user endpoints for this, and they use the `batch_users` scopes. The Zoom plugin in Anthropic's knowledge-work-plugins repository lists these granular OAuth scopes, the permission strings for individual endpoints, in `skills/oauth/references/granular-scopes.md`. "Batch add users" uses `phone:write:batch_users`, and "Update multiple users' properties in batch" uses `phone:update:batch_users`. Both are listed only with an `:admin` or `:master` suffix, so no unsuffixed form is available to choose.

Grace picks one scope for adding and one for updating from these four:

```
phone:write:batch_users:admin
phone:write:batch_users:master
phone:update:batch_users:admin
phone:update:batch_users:master
```